A client service associate is preparing a summary of a household's private holdings for an advisor and wonders what details to collect first. For the alts-brief skill in Anthropic's Claude for Financial Advisors plugin, which briefs on alternative investments, only one input is required: the client or household name. Two inputs are optional. One is a specific fund or manager, for an advisor who wants only part of the book. The other is an as-of or cutoff date, which anchors the "recent activity" portion of the brief to a specific date rather than "latest available". Without that date, recent activity defaults to everything since the last brief, or to the trailing 12 months if this is the first brief. The associate can therefore start with the name alone and add the others when the advisor asks for them.